An e-bike maker on Claude Enterprise runs its fleet backend in Rust and its dealer portal in C#. A developer moving a Claude budget check between them keeps guessing at the capitalization of the client path.

The Spend Limits API sits under the beta namespace in each SDK, spelled by language convention:

| Client | Path |
| --- | --- |
| Rust | `client.beta().organization().spend_limits()` |
| C#, Go | `client.Beta.Organization.SpendLimits` |
| Java | `client.beta().organization().spendLimits()` |
| PHP | `$client->beta->organization->spendLimits` |
| Python | `client.beta.organization.spend_limits` |
| TypeScript | `client.beta.organization.spendLimits` |
| `ant` CLI | `ant beta:organization:spend-limits` |

Rust and Java chain method calls with parentheses, while C# and Go use capitalized members. Whichever client is chosen, it needs an Enterprise Admin API key with `read:spend_limits` for reads or `write:spend_limits` for changes.